The Cyber Verification Program (CVP) from Anthropic allows an applicant who isn't approved to reapply after seven days. That applicant can keep using the generally available Claude models, along with any CVP tier they did get approved for. Reapplying is the best option when something has changed or stronger evidence can support the application. Before trying again, check that the application comes from the right account and that the right kind of verification, business or individual, was completed.